# Incident review: an agent's tool call that never executed

**Setup.** An agent on the Claude API used Claude Opus 5 with `"thinking": {"type": "disabled"}`. Its system prompt included the line "Do not think, just answer."

**What happened.** An order lookup appeared in the reply as plain text instead of as a real tool call. The lookup did not execute, and the text remained in the conversation history that later turns carried along. Other replies held stray `<thinking>` tags.

**Cause.** Claude Opus 5 with thinking switched off can put a tool call into its text and can emit `<thinking>` or other internal tags. A prompt line that tells the model not to think raises the chance of those tags.

**Fix.** The team moved the agent to adaptive thinking and lowered the effort level. Adaptive thinking is what Claude API error messages mean by "enable thinking": either omit `thinking` or send this value:

```json
{"thinking": {"type": "adaptive"}}
```

**Fallback for routes that keep thinking off.** One route had to stay without thinking, so the team deleted the "do not think" instruction there. They made the same edit on a Claude Sonnet 5.5 route that uses `"between_tools"`, the value that model takes to turn thinking off, since such instructions have the same effect on it.

**Related check.** A Claude Haiku 5.5 route returned JSON output and used the team's own tools with thinking off. In that combination Claude Haiku 5.5 can leave out a tool call that it needs, so the route now uses adaptive thinking.

**Monitoring note.** Errors about turning thinking off arrive as 400 `invalid_request_error` responses, and their phrase "thinking is disabled" applies to `"between_tools"` as well as `"disabled"`.